**Before my Claude Managed Agents agent declares a job finished, can a second model look over its work inside the same turn?**

Yes, that is one of the jobs of the advisor. In Claude Managed Agents (beta), an advisor is a second model that the session's primary thread can consult mid-turn for strategic guidance. Reviewing work before finishing is a typical use, and so are planning an approach at the start and getting unstuck when progress stops. The primary thread is the session's main thread, where the agent you configured runs, and it is the only thread with access to the advisor. You enable the advisor through the `advisor` member of the agent's `multiagent` block, naming the model that should give the advice.